Marisol, a museum's only developer, is preparing exhibit catalogues so that a Claude-based assistant on Vertex AI can answer visitor questions. She has cut the catalogues into pieces in two different ways and cannot tell which result is better. One set contains fragments such as half a description with no hint of which painting it concerns.

Cutting documents into pieces is called text chunking, and it feeds a RAG (Retrieval Augmented Generation) pipeline, where retrieved chunks are inserted into the prompt. The goal of chunking gives her a yardstick: chunks should maintain semantic coherence, meaning their content belongs together, and they should provide meaningful context when retrieved. Marisol can read samples from each set and ask whether a chunk still makes sense once pulled out alone. The orphaned half-description fails that check, which counts against the method that produced it.